**Why the Model Context Protocol has notifications**

In the Model Context Protocol (MCP), a server is a program that provides context, and a client is the component inside an AI application (the MCP host) that maintains a connection to one server. A notification is a JSON-RPC 2.0 message with no `id` field, so no response is expected or sent. In protocol version 2026-07-28, change notifications are opt-in: a client requests them by sending `subscriptions/listen`, which opens a long-lived stream. Four reasons explain why this mechanism matters.

The first is that environments are dynamic. The tools that an MCP server offers may come and go, depending on the server's state, its external dependencies, or the user's permissions. A tool list that was accurate when the client fetched it can later be wrong.

Efficiency is the second reason. Because a client is told when an update occurs, it can poll less often. Polling does not disappear, however. Delivery is best effort, with no guarantee that every notification will be sent or received, particularly across transport reconnects. Clients should therefore also rely on polling to keep their results fresh.

Third comes consistency. Notifications help a client keep its view of the server's available capabilities up to date. A client that receives `notifications/tools/list_changed` typically reacts by sending a new `tools/list` request, which brings its picture back in line with what the server offers.

The fourth reason is real-time collaboration. An AI application that hears about changes as they occur can be responsive and can adapt to changing contexts, instead of working from a snapshot that it took earlier.